**What can I filter on in a Claude Tag domain entry?**

*Terse version: available fields, which are mandatory, how they interact?*

The `match` object in the Claude Tag API (beta, Claude Enterprise only) takes four lists: `hosts`, `ports`, `methods` and `path_patterns`. Only `hosts` is required, for allow and block entries alike. Ports are numbers from 1 to 65,535. A request matches when it fits at least one item in every list.

```json
{
  "match": {
    "hosts": ["example.com"],
    "ports": [443],
    "methods": ["GET", "POST"],
    "path_patterns": ["^/docs/"]
  },
  "action": {"type": "allow"}
}
```

This entry covers a `GET` or a `POST` to `example.com` on port 443 under `/docs/`, and a request that misses any one list doesn't match. Ruby names `methods` as `http_methods`. `path_patterns` becomes `pathPatterns` in Java and PHP and `PathPatterns` in C# and Go.